The channel manager role in Claude Tag (Enterprise plan) should be left as it was created: assigned to its Slack channel, with **Claude Tag channel setup** as its only permission. If its permissions are changed on the Roles page, the channel's **Add managers** list stops recognizing the role and refuses to add or remove managers, showing a notice that points to the Roles page. Setting the permissions back to exactly **Claude Tag channel setup** recovers it, and the group and its members are kept. Other permissions for channel managers belong in a separate role.